Several Claude Platform workspaces can share one customer-managed encryption key, so a webhook event about that key names the key and the organization but not a workspace. Its time value, such as `2026-11-20T09:14:07.482913Z`, says when Anthropic first tried delivery, not when the key changed state, and your parser should accept fractional seconds in it. These details describe `external_key.failed` and `external_key.recovered` from organization webhooks (beta): an object with `type` set to `event`, a `whe_` ID, `created_at`, and `data` holding `type`, an `ekey_` ID and `organization_id`.